Mei maintains a small open-source library. She ran a Claude Code cloud session from the Code tab in Claude Desktop, and now she wants the resulting work on her laptop. Her local clone shows no trace of the branch that the session used.

A cloud session can create a branch that doesn't exist on the local machine, and two Git commands, run in order, bring it over:

```bash
git fetch origin <branch-name>
git checkout <branch-name>
```

The first command fetches the branch from `origin`, and the second switches to it. Mei replaces `<branch-name>` with the real name, which she can get by clicking the branch name in the session and selecting **Copy branch name**. The same two commands are the fix when opening the session in the Claude Code CLI reports "Branch doesn't exist yet."